**Q: What does `harness_paths` in `_state.json` do to a round?**

It determines whether the next eval run stops for approval. In the `/claude-api hillclimb` loop, which edits a Claude-powered app and re-runs a fixed eval each round, the round's diff is saved as `vN/change.patch`. If that patch touches any path listed in `_state.json.harness_paths`, the next run stops for `--approve-harness`.

Plan for a person to be present on such a round. The diff is shown to the user, and the loop waits for their OK instead of running the round unattended.